**Before and after: repairing the `container` in an Agent Skills request**

Agent Skills are folders of instructions, scripts and resources that a Claude Messages API request lists under `container["skills"]`. This Python draft is meant to pair Anthropic's Excel Skill with a custom DCF (discounted cash flow) analysis Skill for a production financial model.

*Before:*

```python
container = {
    "skills": [
        {"type": "custom", "skill_id": "xlsx", "version": "latest"},
        {"type": "anthropic", "skill_id": "skill_01AbCdEfGhIjKlMnOpQrStUv", "version": "20251013"},
    ]
}
```

The types are swapped. A short ID such as `xlsx` marks a pre-built Skill, which takes `"type": "anthropic"`. A `skill_01...` ID marks an uploaded Skill, which takes `"type": "custom"`.

The version formats are crossed as well. Dates such as `20251013` version Anthropic's Skills. Anthropic issues new versions as updates are made, so an exact date gives stability. A custom Skill takes an auto-generated `skver_...` ID, returned as `new_version.id` when you run `new_version = client.skills.versions.create(...)`, or `"latest"` for whichever version is newest.

*After:*

```python
response = client.messages.create(
    model="claude-opus-5-6",
    max_tokens=4096,
    container={
        "skills": [
            {"type": "anthropic", "skill_id": "xlsx", "version": "20251013"},
            {
                "type": "custom",
                "skill_id": "skill_01AbCdEfGhIjKlMnOpQrStUv",
                "version": "skver_01AbCdEfGhIjKlMnOpQrStUv",
            },
        ]
    },
    messages=[
        {"role": "user", "content": "Build a DCF valuation model for a SaaS company"}
    ],
    tools=[{"type": "code_execution_20250825", "name": "code_execution"}],
)
```

Both kinds share one list, and both need the code execution tool shown in `tools`. The user message needs no instruction about which Skill to apply. `claude-opus-5-6` sees both names and descriptions in its system prompt, turns to a Skill on its own when it is relevant, and reads the complete instructions only when they are needed.